# Troubleshooting: the wrong MCP App widget is live or disabled

These entries concern MCP App widgets in Claude that run the supersession election with `@modelcontextprotocol/ext-apps` in TypeScript. In that pattern, copies of a widget broadcast a server-minted key (`createdAt` and `seq`) on a `BroadcastChannel`, and older copies disable themselves.

## An old copy stays live after a newer one appears

Check whether the old copy's `toolresult` event contained a key in `structuredContent`. The basic listener announces only when it finds one, so a keyless event means no call to `announce()`, the function that broadcasts the key. Such a widget goes on being live regardless of newer copies.

If the key was present, confirm that the message handler records siblings and recalculates. Here `isYounger` compares a sibling's key with the widget's own, and `render` redraws the UI:

```ts
function recompute() {
  superseded = [...peers.values()].some(isYounger);
  render();
}

// at the end of channel.onmessage
peers.set(msg.instanceId, msg);
recompute();
```

The `peers` Map holds each sibling's message under its `instanceId`, and a single younger entry flips `superseded` to true. Remember also that the election covers loaded copies only. Claude can unload a copy that is far out of view, so an older copy can become active again when the user scrolls back to it.

## A widget is disabled by activity in another conversation

Look for a fixed `_meta.ui.domain` on the resource. With one set, conversations and tabs for the connector can share an iframe origin, and where they do, an unchanging channel name lets widgets supersede each other across conversations.

`BroadcastChannel` never crosses origins. Under the default, with no `ui.domain`, Claude derives the origin from both the conversation and the connector, and the broadcast stays inside a single conversation.